**I'm new to this. If I add Glean to Claude, can it help with everyday things like working out who in my company knows a topic, or pulling up an email or a meeting?**

Yes, Glean's Claude marketplace listing covers each of those tasks. It says the connector can find employees by name, role or expertise, so a search by expertise addresses the question of who knows a topic. For email, it says the connector can access both Gmail and Outlook messages. It can also look up meeting details and read specific documents. The tool list includes names that line up with these tasks: `employee_search`, `gmail_search`, `outlook_search`, `meeting_lookup` and `read_document`.